Thabo is a mining engineer from Johannesburg who rotates between sites in Zambia, Botswana and Namibia. He uses an AI assistant to turn shift notes into readable reports, and he has fallen into the habit of saving the work until he is home because he never checked whether it is offered across the border.

Location gives him no reason to wait with Claude, which can be accessed in South Africa and in all three countries on his rotation. The Southern African countries where Claude is accessible are Angola, Botswana, Eswatini, Lesotho, Malawi, Mozambique, Namibia, South Africa, Zambia and Zimbabwe. If his employer assigns him to a project outside these ten, he can look up the new country in the Claude Help Center article "Where can I access Claude?", which names every supported location.